Some coding tasks go wrong on details that are easy to miss. A schema change breaks if one reader of the old shape is never found, a flaky test hides its cause, and a bug in someone else's code sits in unfamiliar territory. For work like this in Claude Code, you want Claude to examine more edge cases and verify more before replying, and you accept a slower answer that uses more tokens. Raising the effort level, which controls thinking length, gets you that. Run one of these in the session:

```
/effort high
/effort xhigh
```